Freight quotes at a shipping broker start on Claude Fable 5.2, and a home-made router sometimes hands the chat to a different model. The first answer after a handoff is occasionally slower and pricier, though the logs show only successes.

Lost reasoning can explain this. When a router switch, a client-side retry, or a classifier refusal fallback moves a conversation from Claude Fable 5.2 to another model, Claude Fable 5.1 included, the API drops the thinking blocks that model can't read. The request succeeds and the dropped input tokens aren't billed, but the model works without that reasoning, which can raise cost and latency on the first turn after the switch.

To see the drops, send this beta header:

```text
anthropic-beta: thinking-binding-controls-2026-08-01
```

`input_transformations` in the response then lists each dropped block with `reason: "model_binding_mismatch"`, which the broker can log next to each handoff.